**What did Salesforce announce about Claude and Agentforce 360, and when?**

In October 2025, Salesforce named Claude a preferred model for Agentforce 360 and the first model fully contained inside Salesforce's trust boundary. Anthropic's Salesforce case study, originally published Oct 26 2026, records both designations. The wording is "a preferred model," and the "first" applies to being fully contained inside the trust boundary. The study explains what that containment involves: Claude traffic stays within Salesforce-managed virtual private clouds under Salesforce's existing security controls. The October 2025 step came before Claudeforce, with which the companies deepened their partnership in August 2026.